**Q: crm-autopilot, "Log this call." What are the steps?**

The log-call worked example for the crm-autopilot skill, part of Anthropic's small-business plugin, handles that request in six steps:

1. **Identify intent:** the request is recognized as the call path.
2. **Gather context:** the meeting is found on the calendar, confirmed with the user, and its details are read.
3. **Resolve contact and deal:** attendees are looked up in HubSpot, a missing contact is created, and the deal is matched.
4. **Execute:** a call activity is written on the deal.
5. **Approval gate:** the contact creation was announced before writing, and the activity is written inline because the user asked for it explicitly.
6. **Report:** the user gets a summary of what was logged and created.